`thinking.display` controls whether an interface receives the narration that Claude Fable 5.2 writes between tool calls. Claude Opus 5 returns that narration as `text` blocks, while Claude Fable 5.2 returns it as progress-update `thinking` blocks, at most one before each tool call. The value `"updates"`, which is in beta, delivers the progress updates as text and keeps reasoning hidden. The value `"summarized"` delivers both. After setting either one, render the non-empty `thinking` blocks that appear between `tool_use` blocks.